**Worked example: reading the response to a Claude Tag workspace update**

In the Claude API (beta), a successful Update Slack Workspace call (`POST /v1/organizations/claude_tag/slack_workspaces/{id}`) answers with status 200 and a `BetaClaudeTagSlackWorkspace` object. An example body with placeholder values follows, with `sources` shortened to two of its six entries.

```json
{
  "id": "id",
  "created_at": "2019-12-27T18:11:19.117Z",
  "settings": {
    "enabled": true,
    "environment_id": "environment_id",
    "guest_policy": { "type": "allow" },
    "instructions": "instructions",
    "model": "model",
    "reply_mode": { "type": "automatic" }
  },
  "slack": { "workspace_id": "workspace_id" },
  "sources": {
    "enabled": { "slack_channel_id": "slack_channel_id", "type": "slack_channel" },
    "instructions": [
      { "slack_channel_id": "slack_channel_id", "type": "slack_channel" }
    ]
  },
  "type": "slack_workspace",
  "updated_at": "2019-12-27T18:11:19.117Z"
}
```

The object stands for a Slack workspace that the organization connected on its own or by way of its Slack Enterprise Grid. Its settings are the ones the workspace stores, or with `include_inherited` the ones that apply in it.

Seven fields sit at the top level: `id`, `created_at`, `settings`, `slack`, `sources`, `type` and `updated_at`. The `slack` field contains `workspace_id`, and `type` reads `"slack_workspace"`.

Inside `settings` are six names. Two of them, `guest_policy` and `reply_mode`, are objects with a `type` field, here `allow` and `automatic`.

The full `sources` object repeats those six names: `enabled`, `environment_id`, `guest_policy`, `instructions`, `model` and `reply_mode`. Five entries are single objects holding `slack_channel_id` and a `type` of `slack_channel`. The `instructions` entry alone is an array of such objects.